Kofi's reporting tool sends analysts to a web page to approve a dashboard export. He encodes every filter and column choice in the query string, and the address for complex reports has grown past 10 KiB. Analysts chatting with Claude find that they can decline those prompts but can't continue.

He is using an MCP elicitation link request, in which a remote MCP server gives the person a link to open in their browser during a tool call. In a Claude chat conversation, on specification version 2026-07-28, a link should keep to 8 KiB in length, because Claude refuses a longer one. When Claude refuses a link in chat, the person can decline but not continue.

Kofi needs a shorter address. It should also use `https`, carry no user name or password, and have an ASCII host name with no label that starts with `xn--`.